When a customer cancels, a social-media scheduling app retires the group of saved account logins its agent used for them. One such action sets off a burst of notifications, and the developer suspects duplicate delivery.

The burst is expected. In Claude Managed Agents, a vault has underlying credentials, and webhooks (beta, on the Claude API and Claude Platform on AWS) report on both levels. Vaults emit `vault.created`, `vault.archived` and `vault.deleted`; credentials emit `vault_credential.created`, `vault_credential.archived` and `vault_credential.deleted`.

Archiving a vault sends `vault.archived` plus one `vault_credential.archived` for each credential. Deleting it sends `vault.deleted` plus one `vault_credential.deleted` for each. A credential event can therefore come from a direct action or from the vault above it. After either deletion event there is nothing to fetch, so the event is final.